Yesterday a developer at a game studio pushed a fix to the repository that holds the studio's plugins. Today Luca, an Owner of the studio's Claude Team organization, can't tell whether Claude has picked up the change. He also remembers an old repository that nobody maintains and would like it gone.

Both jobs belong to **Marketplaces** in **Organization settings**, available on Claude Team and Enterprise plans as a tab of **Plugins & skills** or as a separate page. It lists the repositories and catalogs that the organization's plugins come from, with the sync status of each one. Luca opens https://claude.ai/admin-settings/skills?tab=marketplaces and reads the status of the studio's repository. There he can re-sync that marketplace and turn on automatic sync for it. The abandoned repository can be removed as a source from the same tab or page.